# Quick start and full setup compared: the legal-clinic plugin

A supervising attorney who sets up the legal-clinic plugin from Anthropic's claude-for-legal repository chooses between two paths in its cold-start-interview skill, the one-time interview that writes the clinic's configuration.

**Quick start**
- Time: about 2 minutes.
- Asks for: practice area(s), jurisdiction and supervision model basics.
- Supplies: working defaults for client-letter format, IRAC scaffolding and deadline cadence.
- Marks: `[DEFAULT]` on everything else in the config.

**Full setup**
- Time: about 15 minutes.
- Adds: the ethical-preconditions record, supervision flag triggers, document templates for each practice area drawn from the clinic's filings, handbook content that feeds `/ramp` (the students' onboarding command), local court rules that feed `/draft`, and semester dates.

The choice carries forward because `/ramp`, `/client-intake`, `/draft`, `/client-letter` and `/status` all read from the configuration that the interview writes. The skill's own argument is that a generic configuration gives students generic output: a default supervision model, default filing conventions and a generic client-letter tone. The first week of a semester then goes to correcting what the tool assumed about the clinic. By the same reasoning, more specific answers leave a new student less to unlearn.

A quick start can be extended later. The first command below runs the whole interview at any time, and the second redoes a single part:

```
/legal-clinic:cold-start-interview --full
/legal-clinic:cold-start-interview --redo <section>
```

The quick path's closing message tells the attorney that when a skill's output feels off, the cause is usually a default that should be tuned.